**Q: Could someone show a minimal two-turn Python example for the Claude Agent SDK, where the agent analyzes code and then changes it?**

Open one `ClaudeSDKClient` and send both prompts through it:

```python
import asyncio
from claude_agent_sdk import ClaudeSDKClient, ClaudeAgentOptions


async def main():
    options = ClaudeAgentOptions(
        allowed_tools=["Read", "Edit", "Glob", "Grep"],
    )

    async with ClaudeSDKClient(options=options) as client:
        await client.query("Analyze the auth module")
        async for message in client.receive_response():
            print(message)

        await client.query("Now refactor it to use JWT")
        async for message in client.receive_response():
            print(message)


asyncio.run(main())
```

Each turn is a `query()` followed by a loop over `receive_response()`. The second prompt can say "it" because both calls share the client, and therefore the same session (conversation history), so the agent still has its analysis of the auth module.